**Minimal TypeScript to print the cost as my agent runs?**

*Just started with the Claude Agent SDK in TypeScript. What's the shortest way to log cost?*

Import `query` from `@anthropic-ai/claude-agent-sdk`, iterate over its message stream, and log `total_cost_usd` whenever a message has type `"result"`:

```typescript
import { query } from "@anthropic-ai/claude-agent-sdk";

try {
  for await (const message of query({ prompt: "Summarize this project" })) {
    if (message.type === "result") {
      console.log(message.total_cost_usd);
    }
  }
} catch (error) {
  console.error(`Session ended with an error: ${error}`);
}
```

Keep the try/catch, since a single-shot `query()` throws after yielding an error result. This example uses single message input mode. More than one result can arrive, each holding the call's running total, so the last nonzero value is the one to keep. It is an estimate computed on the client.